**Review Comments on a Draft Success Plan for Claude Ticket Routing**

An engineer building support ticket routing on the Claude API circulated four draft goals. The reviewer's comments follow each one.

**General comment.** None of these goals can be measured yet. Success criteria should be worked out with the support team and should have measurable benchmarks, thresholds, and goals. The standard criteria for LLM-based routing are classification consistency, adaptation speed, multilingual handling, edge case handling, bias mitigation, prompt efficiency, and explainability score. Your draft touches four of them.

*Draft: "Similar tickets should be classified the same way."*

This is classification consistency, which is crucial for reliable routing over time. State the method: test the model periodically against a set of standardized inputs. State the threshold too: a consistency rate of 95 percent or higher.

*Draft: "Strange tickets should not break routing."*

Call this edge case handling. Assemble a test set of unusual or complex tickets, measure routing accuracy on it, and aim for at least 80 percent.

*Draft: "Routing should be fair."*

The criterion is bias mitigation, meaning fairness across customer demographics. Commit to regular audits of routing decisions, and aim for routing accuracy that stays within 2–3 percent across all customer groups.

*Draft: "Agents should like the explanations."*

Use an explainability score, which evaluates the quality and relevance of Claude's explanations for its routing decisions. Human raters can score them on a scale. On a 1–5 scale, for example, the goal is an average of 4 or higher.

**Remaining gap.** Please ask the support team about adaptation speed, multilingual handling, and prompt efficiency before the plan is approved.